**Someone on my team said the Claude desktop app can fill out web forms in the browser. That's real, isn't it? How do I get it going?**

It's real. The feature is Claude in Chrome, which is included as a connector in the Claude desktop app. Connectors are what allow Claude to work with tools like your apps and databases. Claude in Chrome is ready to use when you enable it, and you can turn it on in any conversation. After that, Claude can navigate, click, and fill forms in your browser from the desktop app. You can start the task without switching windows. The step to remember is enabling it, since the browser actions depend on the connector being turned on.